**Two home screens: Claude Desktop before and after version 4**

Claude Desktop connected to Claude for Government has two layouts, and the app version determines which one a person sees.

In versions before version 4, the user picks a mode before typing. Chat is for questions, web searches, and attached files. Cowork is for working in a folder. The two modes are presented in one of two ways: as tabs at the top of the sidebar, next to Code (the software development area), or as a choice inside the message box. Where Cowork is a tab, the user's projects are found on that tab. A Cowork option that can't be selected means Cowork isn't available on that computer.

Version 4 and later drop this step. The home screen has a single message box, with no choice between Chat and Cowork. The user types what they need, and earlier conversations are listed in the sidebar. Someone on an earlier version who sees neither Chat nor Cowork should follow the instructions for the version 4 layout.

**Identifying the version.** Open **About** from the app's menu and read the number before the first dot. A 4 or higher means the single message box layout, and a lower number means an earlier version.

**Moving to the newer layout.** Select **Check for Updates** in the app's menu. A user who can't do that should ask their IT administrator to update the app.